**Four comparison statuses: `passed`, `matches_profile`, `exceeds_baseline`, `review`**

These Security posture `status` values from the Claude Compliance API describe how an automatic control's current value stands against its recommended value. `passed` says the value meets the recommendation, `matches_profile` says the two are equal, and `exceeds_baseline` says the value is stricter. `review` says it is looser. The name `review` sounds neutral, but it carries the `rating` `failed` and appears as Failed on the Security posture page. It is unconnected to `review_due`, which is an attestation state.